**Before deleting Claude Code sandbox mask files**

Sandbox mask files are 0-byte read-only placeholders that Claude Code's sandbox uses at write-deny paths on Linux and WSL2 with filesystem isolation on. One that a sandbox is still using is a live part of its write protection, so don't delete it yet. First quit every session that can write where the files are: sessions in the project, in a worktree of it, or with it added as a working directory, plus background sessions and any session where `/status` showed the warning. Then wait until any command those sessions left running has finished.